**I assumed my Zoom chatbot token would come with a refresh token that I store and reuse. Did I miss a field somewhere?**

No field is missing, because that flow has no refresh step. According to the zoom-oauth skill in the partner-built Zoom plugin (anthropics/knowledge-work-plugins), tokens from Client Authorization, the `client_credentials` grant used for chatbot message operations, expire after 1 hour and have no refresh flow. The example response in the skill contains `access_token`, `token_type`, `expires_in`, `scope` and `api_url`, with no `refresh_token`. When the hour is up, the app simply requests a new token with the same call:

```bash
POST https://zoom.us/oauth/token?grant_type=client_credentials

Headers:
Authorization: Basic {Base64(ClientID:ClientSecret)}
```